An earnings preview of one company also needs a view of its sector: tailwinds and headwinds at the sector level, macro data, and competitive dynamics. Claude is instructed to gather these through the Kensho Grounding search "[company industry/sector] sector outlook trends". That query is the fifth of five in Phase 4 of `earnings-preview-single`, under the heading "Sector context". The skill ships in the S&P Global plugin in the anthropics/financial-services GitHub repository.